**Why an MCP SDK may still contain session code after sessions were removed**

Older Model Context Protocol (MCP) versions still have sessions, so an SDK that speaks several versions needs a way to produce session IDs for them. Such an SDK keeps that logic instead of deleting it. If client and server negotiate the newer, sessionless version, execution can never reach the logic, and no session ID is produced. This arrangement comes from SEP-2567, "Sessionless MCP via Explicit State Handles", created on 2026-03-11, and it applies to SDKs that support more than one protocol version.